**Step 11 of supplier-quote-request: reading bids**

In Step 11, the supplier-quote-request skill of Claude for Manufacturing converts each returned bid into a supplier bid record whose shape is set by `shared/contracts/supplier-bid.md`. A bid may arrive as a PDF, an email, a spreadsheet or pasted text, and each value in the record notes where it came from. The governing rule is "Map, never normalise": a lot price is not treated as a unit price, and a supplier's silence on the clauses is not taken as acceptance. When a bid is off-format, `fields_missing` lists every field not supplied, and a restatement is drafted.